Lena runs a cleaning company and hired a new worker this week. She needs to get him onto payroll with his hourly rate, answer another employee's question about pay, and check on the business loan she took out through QuickBooks.

The Intuit QuickBooks Plugin for Claude reaches into both payroll and QuickBooks Capital. According to its listing, it gives fast read-only answers on both, so Lena can look up payroll details for the employee who asked. When needed, it also lets her add an employee or set base pay, which covers the new hire. For the loan, she can check her QuickBooks Capital loans in Claude, along with peer lending benchmarks.